The administrator at a translation agency gives a Go developer a Claude API key and mentions that it is not tied to a single workspace. The developer is building a subtitle-drafting job and needs its requests to say which workspace they belong to.

With the Claude API Go SDK, that is done by a header set when the client is created. For a key that is not scoped to one workspace, the client names the workspace in `anthropic-workspace-id`:

```go
client := anthropic.NewClient(option.WithHeader("anthropic-workspace-id", "wrkspc_..."))
```

The developer replaces `"wrkspc_..."` with the id of the workspace that the subtitle job should use. `option.WithHeader` is a client option, so the file imports `"github.com/anthropics/anthropic-sdk-go/v2/option"` alongside the main `"github.com/anthropics/anthropic-sdk-go/v2"` package.